`client.beta().sessions().resources().delete(...)` detaches a resource, such as an attached file, from a Managed Agents session in the Anthropic Java SDK. Its first argument is the ID of the resource. The session ID is supplied through the second argument, a `ResourceDeleteParams` from `com.anthropic.models.beta.sessions.resources`, set with `.sessionId(...)`. Here `resource` is the object returned when the file was attached.

```java
import com.anthropic.models.beta.sessions.resources.ResourceDeleteParams;

client.beta().sessions().resources().delete(resource.id(), ResourceDeleteParams.builder()
    .sessionId(session.id())
    .build());
```